Consistent, high-quality support for merchant partners at scale was the need that Grab identified as crucial. The cause was twofold: the company's rapid growth and its extensive merchant network across Southeast Asia. This account comes from Chris Collard, a Product Manager at Grab, who is quoted in Anthropic's case study on how the super-app uses Claude in its Merchant AI Assistant.